To decide which agent actions need sign-off, the developer of a photography studio's file-organizing assistant keeps a hand-written list of tool names in her app: anything using `bash` or `write` gets a prompt, and the rest is ignored. The list is a guess about when the agent is actually waiting.

Claude Managed Agents, the hosted agent service she builds on, already states the answer on the event. The tool-use event's `evaluated_permission` field tells the client whether confirmation is needed. The value `ask` means that the call is paused until a `user.tool_confirmation` arrives.

She drops the name list and branches on the field instead, sending `user.tool_confirmation` for every event where it equals `ask`, at the moment the event arrives. A missed one is costly: the paused call waits indefinitely, and without async tools it blocks new messages.